Marcus paints houses. Halfway through a job, a homeowner asked when he would be replacing the rotted trim, which she had assumed came with the price. Nobody had written it down either way.

The proposal-builder skill in Anthropic's Small Business plugin calls "What's not included" the most valuable section in a proposal. It reasons that scope disputes are where service businesses lose money, and that they begin with what nobody wrote down. The section should list anything a reasonable customer might assume is covered.

Lines from the skill's own rooftop-unit example show the format:

```
Not included:
  - Ductwork replacement or modification beyond reconnection
  - After-hours or weekend labor
```

For Marcus, trim replacement would be such a line. As the skill puts it, "Every line is a conversation that happens now instead of an argument later."